Writing your own code to tell a Claude model that a tool call is still in progress, then supplying the result afterward, is how async tools work in the Messages API. Carrying that pattern into a Claude Managed Agents session would be a mistake: there the server reports the running call to the model, and no call receives more than one result. That second, separate feature is Managed Agents async tools.